A team lead hears his engineers complain that they are being woken up too often, some nights for nothing. He has no figures showing whether things are improving or getting worse.

The measure that answers this in Anthropic's On-Call Kit, a reference implementation that puts Claude in a team's incident channel, is called on-call health. Defined in the kit's `eval/replay.md`, it tracks incidents and pages week over week. The counts are split into business-hours and off-hours, and false pages are tracked as well.

With that split, the lead can see off-hours pages separately from daytime ones and compare this week with last week. The false-page count addresses the complaint about being paged for nothing. On-call health is one of the kit's three standing operational metrics, which are tracked weekly and judge the system rather than any single diagnosis.